Three client records sit in a review queue at a sales-forecasting product. The first shares a domain with a row in Anthropic's CSV, the second shares only a company name, and the third matches nothing.

The CSV is Anthropic's zero data retention (ZDR) eligibility list, and each outcome has its own rule for an end customer (a client of the product):

- **Domain match:** eligible if the legal name on the list is the company that has the agreement with the product's vendor. Otherwise, not eligible through the list.
- **Legal name match only:** eligible once the vendor verifies that it's the company holding the agreement.
- **No match:** not eligible through the list.

The third client still has routes open. The vendor can apply any eligibility criteria that Anthropic approved in writing. The list also changes, so unmatched end customers should be checked again when a new version appears.